One million tokens is the unit in which Claude API prices are quoted, with a rate stated for input and a rate stated for output. A spreadsheet that forecasts spend therefore needs token counts for each direction and the present rate for each. The current figures come from `https://platform.claude.com/docs/en/about-claude/pricing.md`, which is the Claude Platform Pricing page.